**How do I get OpenTelemetry traces out of Claude Desktop on a third-party deployment?**

*We run Claude Desktop on 3P and want traces in our OpenTelemetry collector. Which setting do I flip?*

Set the managed-configuration key `otlpTracesEnabled` to `true`. In the app it is labeled "Export traces". It is a boolean, available in Claude Desktop on 3P (third-party deployments) since version 1.22209.0, and it makes the app also export OpenTelemetry traces to your collector.

The key depends on `otlpEndpoint`. Without `otlpEndpoint` set, `otlpTracesEnabled` has no effect, so if traces aren't showing up, confirm that both keys are configured and that the device runs 1.22209.0 or later.